Claude Managed Agents (beta), scheduled deployments included, is not eligible for zero data retention (ZDR). The one exception is self-hosted Managed Agents under Legacy ZDR. Sessions are stateful resources, and their transcripts persist until you delete them. Managed Agents is also not eligible for HIPAA, a status that covers all of its sub-features. The applicable endpoints are `/v1/agents`, `/v1/sessions` and `/v1/environments`.